**New connections stay open after an edit**

On the standard path, sending a live Linked billing app's change to review puts **Who can link** back to **Test users only** until Anthropic approves it. An app owner that Anthropic invoices for API usage, and that doesn't buy prepaid credits, has no review to send the change to. The same owner faced no review when first publishing the app either. Both exemptions in the Claude Platform OAuth beta come from invoiced billing.